`research-start`, the research roadmap skill of the legal-clinic plugin in Anthropic's claude-for-legal repository, instructs Claude to label every suggested citation with where it came from. A citation retrieved from a legal research connector is tagged `[Westlaw]`, `[CourtListener]` or the name of the MCP tool that returned it. One found by web search gets `[web search — verify]`, and one recalled from training data gets `[model knowledge — verify]`. Citations supplied by the supervising attorney or the case file are marked `[user provided]`.